`anthropic.ThinkingConfigDisabledParam` is the Anthropic Go SDK type that turns off Claude's internal reasoning on a model that allows it. A pointer to an empty value goes into the `OfDisabled` variant of the union assigned to `Thinking` in `MessageNewParams`:

```go
Thinking: anthropic.ThinkingConfigParamUnion{OfDisabled: &anthropic.ThinkingConfigDisabledParam{}},
```

The Claude API accepts this on Claude Opus 5 only at effort `high` or lower. Claude Opus 5.6, Claude Sonnet 5.6 and Claude Opus 5.5 return a 400 for it at every effort.